A nightly PHP job that summarizes support tickets with Claude Fable 5.2 may find that one ticket comes back with a `stopReason` of `'refusal'` and that no other model was tried. That is the Claude API's behavior when nothing has been configured: the refused request ends. The feature that addresses it is called refusal fallbacks, and a developer has to opt in explicitly. When the primary model is Claude Fable 5.2, the fallback should point at `claude-opus-4-8`; server-side fallbacks are in beta.